**How do filters combine on `/v1/organizations/analytics/artifacts`? AND or OR?**

It depends on whether the dimension repeats. The Claude API's Get Artifact Activity endpoint takes `filter[]` entries in the form `dimension:value`, for example `filter[]=rbac_group_id:{id}`. Entries for the same dimension are joined with OR, and entries for different dimensions are joined with AND. A request can carry at most 100 entries.

This request returns shared artifacts that came from either `chat` or `cowork`:

```bash
curl -G https://api.anthropic.com/v1/organizations/analytics/artifacts \
    -H 'anthropic-version: 2026-10-21' \
    -H "Authorization: Bearer $ANTHROPIC_API_KEY" \
    -d 'date=2026-09-01' \
    -d 'filter[]=product:chat' \
    -d 'filter[]=product:cowork' \
    -d 'filter[]=is_shared:true'
```